WRTN is a consumer AI aggregator, meaning a company that gathers AI services into one platform for everyday users, and it operates in South Korea and Japan. It uses Claude, accessed through the Claude Platform, to power natural character interactions and creative storytelling for millions of users across Asia. Anthropic's customer case study on WRTN classifies it as a small company in the entertainment industry, located in the Asia Pacific region.